**Q: I always reboot after uninstalling something so the next install is clean. Should I do that between removing the standard Claude Desktop package and adding the same-version offline one on Windows?**

Don't. With Claude Desktop on third-party (3P), the gap between removing the standard package and provisioning the offline package is the risky part of the replacement. No user has Claude Desktop during that period, and Windows can delete each user's package folder, for example when that user signs in:

```
C:\Users\<user>\AppData\Local\Packages\Claude_pzs8sxrjxfjjc
```

Until provisioning succeeds, make sure that nobody restarts the device, signs in to Windows, or signs out. Tell the device's users beforehand, and provision the offline package right after the removal finishes.